**Q: I moved a colleague into a different group in our identity provider ten minutes ago, and her open Claude Code session still has the old permission rules. I assumed group changes were instant. Is the Claude apps gateway broken?**

Probably not, because group changes arrive in two stages. First, the gateway starts matching her to the new policy at her next silent refresh, which happens within the session lifetime set by `session.ttl_hours` in `gateway.yaml`. Second, a Claude Code session that is already running receives the new policy's permission rules at its next managed-settings poll, and that can come up to an hour after the refresh. The longest wait for her open session is therefore the `session.ttl_hours` window plus about one hour.